**Putting an age limit on Code tab transcripts**

Sessions begun or last continued in the Code tab of Claude Desktop leave transcripts that Claude Code retains however old they get, apart from cases like deleting the session in Claude Desktop. To cap their age, set `desktopSessionCleanupPeriodDays` to a whole number of days, for example `{"desktopSessionCleanupPeriodDays": 90}`, in user settings or managed settings. Zero is both the minimum and the default, and it means no cap. Claude Desktop must be at v4.16336.0 or newer for the cap to reach sessions still shown in the Code tab.